Someone building evals for a commerce agent may need the whole sequence or just one piece of it. The full path has four steps: fixing the case schema, building the runner, authoring the first cases, and finally running, gating and iterating. Passing `design` to the commerce-builder plugin's `/author-commerce-evals` command covers all four. Passing `author` limits the work to writing cases (Step 3), and `ci` limits it to the run-and-gate stage (Step 4). A flow name or dataset name can be given as the argument too, and Claude is instructed to ask the user if the intended job isn't clear.